Two organizations on Claude Platform never share a transparency log for Access Transparency events, because Anthropic keeps one log per organization in this beta feature. Each log is identified by a string made from the prefix `axt.anthropic.com/` followed by the organization's UUID. A verifier can compute the value once and keep using it, since it stays the same as long as the organization exists. The term for this fixed identifier is the log's origin.